The LIMITED DATA flag in the legal-clinic plugin (anthropics/claude-for-legal) is a note that the `cold-start-interview` skill adds when fewer than 10 materials were shared across the interview. It goes at the top of CLAUDE.md, under the written-on date:

```markdown
> LIMITED DATA
```

The note states how many materials the profile was written from and says downstream skills will operate with thinner outputs: `/ramp` covers commands but not clinic-specific procedures, `/draft` uses state defaults instead of local formatting, and `/client-letter` uses generic templates. It advises re-running `/legal-clinic:cold-start-interview --redo` after collecting more exemplars.